**Why a Word document can be unpacked and edited as XML**

The contents of a Word document can be opened up and changed as plain XML because of how the file is packaged: XML files and other resources are bundled together in what amounts to a ZIP archive. That archive is the .docx file. Anthropic's docx skill, found in the resume-generator demo of the claude-agent-sdk-demos repository, relies on this structure when it has Claude unpack a document to read or modify its XML.